The QuickBooks in Claude plugin, launched December 8, 2026, goes further than the QuickBooks connector that was already available. That earlier connector covers reports, invoicing, and payroll lookups. What the plugin adds is read and write access to the general ledger, which is the master record of a business's transactions.